**`~/.claude/remote-settings.json` and invalid entries in Claude Code**

`~/.claude/remote-settings.json` is the cache of server-managed settings, the organization policy Claude Code fetches from Anthropic's servers. A startup running on this cache handles invalid entries exactly as the fetch that wrote it did. Entries that failed validation remain dropped. Keys that fail closed, meaning they fall back to a stricter value when invalid, keep that stricter value. An invalid `cleanupPeriodDays` or `desktopSessionCleanupPeriodDays` value remains in the cached copy and is never applied.